A contractor rebuilding a training company's Windows video app needs one helper that turns each frame into something WPF can draw, and that frame may be handed between threads. The Zoom plugin's guide to the Zoom Video SDK on Windows recommends this method for its WPF sample:

```csharp
private BitmapSource ConvertBitmapToBitmapSource(Bitmap bitmap)
{
    if (bitmap == null) return null;
    
    IntPtr hBitmap = bitmap.GetHbitmap();
    try
    {
        var source = System.Windows.Interop.Imaging.CreateBitmapSourceFromHBitmap(
            hBitmap,
            IntPtr.Zero,
            Int32Rect.Empty,
            BitmapSizeOptions.FromEmptyOptions());
        source.Freeze();
        return source;
    }
    finally
    {
        DeleteObject(hBitmap);  // Prevent GDI handle leak
    }
}
```

A null bitmap yields null. Otherwise `GetHbitmap()` supplies a native handle, `CreateBitmapSourceFromHBitmap` builds the WPF image from it with `IntPtr.Zero`, `Int32Rect.Empty` and empty size options, and `Freeze()` gives the result cross-thread safety in WPF before it is returned. `DeleteObject`, imported from `gdi32.dll`, releases the handle afterwards.